`output_config` is the Messages API request object that holds the `effort` key, and the value of that key picks the effort level, meaning how many tokens Claude spends responding. In the Python SDK it looks like this:

```python
client = anthropic.Anthropic()

response = client.messages.create(
    model="claude-opus-5-6",
    max_tokens=4096,
    messages=[{"role": "user", "content": "Compare two caching strategies"}],
    output_config={"effort": "medium"},
)
```

When no value is supplied, the model's default level applies. Passing that default explicitly and omitting it produce exactly the same behavior.